**Design note: who can use an agent's access under workload authorization grants**

Workload authorization grants (WAG) are in beta for self-hosted Claude Managed Agents. The server signs a grant, a short-lived JWT identifying an agent instead of a user, and exchanges it at an authorization server for an OAuth access token. Four parties can end up exercising that access.

**Callers with a role on the server.** By default, any of them can create agents and vaults, which lets them pick the scope. The real limits therefore come from the authorization server. A rule there that matches more than a single agent lets other agents in too.

**People who drive sessions.** Starting or messaging an agent's session means acting with that agent's access.

**MCP server operators.** Every token that reaches an MCP server can be used by it or handed on. It can even place a token in a tool result, and tool results join the session history. List an MCP server only when you trust whoever operates it. A related setting matters here: leave each token endpoint out of `agent_identity.direct.audiences`, since an MCP server could present an agent token there as though it were a grant.

**The holder of the signing key.** This key can sign on behalf of any agent. After a leak it remains effective for as long as any authorization server still accepts it, so every one of them must drop it.